**`otlpContentCapture`**

`otlpContentCapture` is a Claude Desktop policy key that controls the content of Cowork monitoring events, which Cowork monitoring sends to the OpenTelemetry collector that the organization sets up. With the value `[]`, the events carry metadata only. When the key isn't set, they can include prompt text, model responses and tool inputs. Write the two characters `[]` exactly, because Claude Desktop reads an empty string as if the key weren't set.

```reg
"otlpContentCapture"="[]"
```